**Surely async for tools only (#1391) would have been less work to implement than general tasks?**

SEP-1686, the Model Context Protocol (MCP) tasks proposal created 2025-10-20, argued that the narrower design carried its own costs. Proposal #1391 marked tools as synchronous, asynchronous or both, and that demanded more complex capability negotiation and version handling. On the server side, tool lists would have to be filtered according to what each client was capable of. On the SDK side, sync tools and async tools would need different invocation patterns, and SDKs would have to manage both.

The authors expected this complexity to spread through every layer of the implementation stack, which was one of their reasons for choosing a general task primitive. SEP-1686 is now a historical record of that decision.